`DISABLE_PROMPT_CACHING` is a Claude Code environment variable that disables prompt caching for all models when set to `1`. It takes precedence over the per-model settings, such as `DISABLE_PROMPT_CACHING_HAIKU`, `DISABLE_PROMPT_CACHING_OPUS`, `DISABLE_PROMPT_CACHING_SONNET`, and `DISABLE_PROMPT_CACHING_FABLE`. Once the global variable is set, caching is off for every model, whatever those narrower variables say.

```bash
export DISABLE_PROMPT_CACHING=1
claude
```